At a fintech startup, Sofia's developers reach Claude through a Claude apps gateway. Her team has been testing against an older Opus and wants to keep using it for now, and she also can't tell which versions the gateway actually serves.

Claude Code 2.1.352 touched both points. It updated the Claude apps gateway defaults, so staying on an older Opus or Sonnet requires setting an environment variable: `ANTHROPIC_DEFAULT_OPUS_MODEL` for Opus, or `ANTHROPIC_DEFAULT_SONNET_MODEL` for Sonnet. Sofia sets the Opus variable to the older model she wants to keep.

The release also improved the model picker. Behind a Claude apps gateway, running

```
/model
```

now shows the Opus, Sonnet and Haiku versions that the gateway offers, which tells Sofia what is available before she chooses a version to pin.